"Which of these pieces do we have to host?" asks the lead engineer at a bike-share company. The planned assistant needs to look up dock availability in the company's own system and also search the web for road closure news.

Tool use on Claude Platform answers the question through its main division: tools differ primarily by where their code runs. A client tool runs in the developer's application, and a server tool runs on Anthropic's infrastructure.

The dock lookup is a function the company defines, so it is a client tool. Claude returns a structured call, and the company's code carries it out and reports the result. The news search can use `web_search`, a server tool that Anthropic runs. The team therefore hosts the dock lookup and leaves the search execution to Anthropic.